Take a Slack channel where no level, from the channel up to the organization's Slack defaults, sets an environment for Claude Tag. A read of stored values gives that setting's origin as `null`, while a read of what applies gives:

```json
{"type": "default"}
```

Had the workspace set it, the second read would name the workspace. A value stored on the channel is attributed to the channel in both reads. These origins appear in `sources` (`Sources` in C# and Go), which every channel and workspace object in the beta, Claude Enterprise-only Claude Tag API includes. Instructions follow different rules.